Counter mode of the takedown skill in Anthropic's claude-for-legal ip-legal plugin adds a step for non-lawyers drafting a DMCA counter-notice. Claude is told to ask whether they have reviewed it with a licensed attorney, solicitor, barrister or other authorised legal professional, to say that this step needs licensed professional judgment rather than Claude's review, and to generate a one-page brief for that conversation. Referral resources include a professional regulator's referral service (state bar in the US, SRA/Bar Standards Board in England & Wales, Law Society in Scotland/NI/Ireland/Canada/Australia), law school IP clinics and the ABA IP section (US).